**No pip on the machine I'm working from, only curl. How can I see which versions of the `anthropic` Python package are out?**

Query PyPI's JSON endpoint for the package:

```bash
curl -s https://pypi.org/pypi/anthropic/json
```

The response contains a `releases` object, and its keys are the published versions of the Anthropic Python SDK. This is the alternative to running `pip index versions anthropic`, and either one answers the same question.

For an upgrade from 0.x to 1.x, scan those keys for versions in the 1.x line and use the newest. If none is there, hold off on writing the requirement, since it would be uninstallable. The request needs network access; without it, the fallback is the unverified specifier `>=1,<2`.